`claude_code.assistant_response` is an OpenTelemetry log event that Claude Code added in version 2.1.193. It contains the model's response text, which is redacted unless `OTEL_LOG_ASSISTANT_RESPONSES=1`. If that variable is unset, the event follows `OTEL_LOG_USER_PROMPTS`. As a result, deployments that already log prompt content will start receiving response content when they upgrade. Logging stays prompts-only with this value:

```
OTEL_LOG_ASSISTANT_RESPONSES=0
```